Logging tool calls by origin is possible when a Claude API tool lists both `"direct"` and a code execution value in `allowed_callers`. Each call arrives as a `tool_use` block that identifies who made it. The log should treat the tag `code_execution_20260120` as the marker of a call from sandboxed code, because response blocks use that tag whichever code execution tool version the request declared, `code_execution_20260521` included. The place to read this information is the block's `caller` field.